**Many prompts with shared settings in one Rust batch**

When several prompts use the same model and token limit, the settings only need writing once. List each prompt beside its ID, then let one closure build every entry for Claude's Message Batches API. In the Anthropic Rust SDK the closure returns a `BatchCreateRequest`, and the resulting array is submitted with `client.messages().batches().create(requests).await?`.

```rust
let pairs = [("request-1", "Summarize Hamlet"), ("request-2", "Summarize Macbeth")];
let requests = pairs.map(|(id, prompt)| {
    let params = BatchCreateRequestParams::builder()
        .model("claude-opus-5-6")
        .messages([MessageParam::user(prompt)])
        .max_tokens(16000)
        .build();
    BatchCreateRequest::builder().custom_id(id).params(params).build()
});
client.messages().batches().create(requests).await?;
```